**drop_block on Claude Sonnet 5.5 and Claude Haiku 5.5**

*Does `prefix_mismatch_behavior: "drop_block"` work with any thinking config? Moving a compacting chat app to Claude Sonnet 5.5.*

Not on that model. The setting, sent with the `thinking-binding-controls-2026-08-01` beta header, tells the Claude API to drop thinking blocks that fail the prefix check, as happens on models with preserved thinking when turns are kept after a threshold compaction summary (beta, edit `compact_20260112`). Claude Sonnet 5.5 and Claude Haiku 5.5 honor it only when the request uses `thinking: {"type": "adaptive"}`. Under every other thinking setting on those two models, the cleanup is your job: remove the `thinking` and `redacted_thinking` blocks from the assistant turn that you reinsert, and omit that turn if it has no content left.